**`/status` lists `hooks`, so my Enterprise Admin Console hooks are working, right?**

Not necessarily. Once a developer starts Claude Code again, the **Managed settings (remote)** row in `/status` names which of `hooks` and `statusLine` Claude Code took from your console JSON. That tells you the setting arrived. It doesn't prove the hooks loaded, because the row names `hooks` even when Claude Code couldn't read them.

The sign of that problem is elsewhere: Claude Code shows a settings error when it starts, and the error says the hooks couldn't be read. Ask the developer to look at both the `/status` row and the startup messages.